**How to work through the Claude Managed Agents guided tutorials**

Anthropic's cookbooks for Claude Managed Agents (CMA) include guided tutorials that each teach one primitive end to end. The steps below follow the order in which the launch-your-agent skill's example bank, collected on 2026-06-14, lists them. Only the first is singled out as the entry point.

1. Begin with CMA_iterate_fix_failing_tests. A do→observe→fix loop on a failing test suite introduces agents, environments, sessions, file mounts and the streaming event loop.
2. Learn multi-turn steering in CMA_orchestrate_issue_to_pr, which runs issue → fix → PR → CI → review → merge and recovers mid-chain.
3. Open CMA_explore_unfamiliar_codebase for grounding in a codebase. It also shows how to add resources to a session that is already running, with `sessions.resources.add`.
4. Bring a person into the loop with CMA_gate_human_in_the_loop, an expense approval built on the custom tools `decide()` and `escalate()`. It teaches the `requires_action` idle bounce.
5. Study CMA_prompt_versioning_and_rollback for agent versioning, regression detection, version pinning and rollback.
6. Move to CMA_operate_in_production, which covers MCP toolsets, vaults for per-end-user credentials, webhooks and resource lifecycle.
7. Use CMA_remember_user_preferences to see memory stores learn and recall customer preferences across sessions.
8. Build a multiagent setup in CMA_coordinate_specialist_team, with one coordinator and three scoped specialists.
9. Finish with CMA_verify_with_outcome_grader, which teaches Outcomes, a loop in which work is graded and then revised. The launch-your-agent skill uses this loop as its default kickoff pattern.